**Our CI should publish a new release of an existing Claude skill on each merge. Is there a top-level versions endpoint for that?**

Versions don't sit at the top level. In the Claude Platform Skills API they are a sub-resource of a skill, so the route nests under the skill's ID. The operation is Create Version:

```
POST /v1/skills/{id}/versions
```

Your pipeline needs to know the existing skill's ID, for example `skill_abc123`, and would post to `/v1/skills/skill_abc123/versions`. That differs from `POST /v1/skills`, which is Create Skill. On the Claude Managed Agents side, an agent's skill reference has an optional `version` field that takes `"latest"` or a specific version number, and it defaults to `"latest"` when omitted.